**I thought `value` in a workspace rate limit was always the workspace's custom override. But I'm seeing items where it matches `org_limit` exactly. Which is it?**

`value` is not always an override. In a WorkspaceRateLimitValue, an item of the `limits` array returned by the Claude API's List Workspace Rate Limits endpoint, `value` is the workspace's value for that limiter type, and its origin depends on `source.type`. When `source.type` is `workspace`, `value` is the workspace-level override. Otherwise it is the organization's value, and then `value` equals `org_limit`. Those organization-sourced items are listed only when `include_inherited` is `true`. To learn where a number came from, check `source.type`.